**The "Recalculation reminder" guardrail of tres-cost-basis**

The "Recalculation reminder" is a guardrail in the tres-cost-basis skill of the TRES Finance plugin for Claude Code. It directs Claude, after any configuration change, to remind the user that cost basis needs to be recalculated for the change to take effect. The changes it lists are the strategy (such as FIFO or LIFO), reevaluations, spec-ID rules for specific lot disposal, and fiat edits.